A pull request can be reviewed visually on a Miro board, where a table of file changes sits alongside architecture diagrams and summary docs, with a link from the pull request pointing to the review. Any pull request can be handled this way. The skill that builds such a review is `/miro-code-review`, included in the Miro plugin for Claude Code for development workflows.